**Q: If I use the roadmap-update skill in Anthropic's product-management plugin to reorder my priorities, why would Claude ask for my reasons first?**

The skill instructs it to. When reprioritizing a roadmap, Claude is told to always ask what changed. The reasoning given is that "priority shifts should be driven by new information, not whim." In the skill's workflow for the Reprioritize operation, the kinds of change it has in mind are new information, a strategy shift, a resource change or customer feedback. Before asking to move one initiative above another, it helps to have an answer ready about what you learned or what happened that justifies the new order.